**Q: If I shave seconds off with the claude-api skill, do I lose sight of what it does to spend? I care about both.**

No. The claude-api skill has two sibling workflows with different goals: `latency-optimize` cuts the wait per completed task, and `cost-optimize` lowers spend. When speed and money both matter to you, every table carries a column for each, so a change's seconds sit next to its dollars.

`latency-optimize` also reports seconds, quality and cost together as a ground rule. Where a faster result depends on paying more, it shows beside it what the changes that add no cost achieve on their own. Agreeing to start the sibling workflow only starts it; its sign-offs and billed runs each need their own yes.